Reading through the JSON for an old alert receiver, a developer at a wedding-photo gallery service looks for some flag saying whether the company's newly added encryption key protects it. He finds none.

No such field exists. With organization webhooks (beta, Claude API), an endpoint created before the default workspace's customer-managed encryption key took effect keeps each value under Anthropic's key until a request encrypts that value. Moving everything under the customer's key takes two Admin API requests:

1. Send any update with `POST /v1/organizations/webhooks/{webhook_endpoint_id}`, which covers `name` and `description`.
2. Call `POST /v1/organizations/webhooks/{webhook_endpoint_id}/regenerate_signing_secret`, which covers the signing secret.

Both need the `anthropic-beta: webhooks-2026-10-07` header. The old secret stops working at once, so he should update the receiver right away. From then on, the endpoint depends on his key being usable.